Qualification is the condition attached to one way of staying on zero data retention. The situation arises when a Claude model requires 30-day data retention, the organization's legacy zero data retention (Legacy ZDR) arrangement doesn't cover it, and the Claude API returns its data-retention-required error. An organization that qualifies does not have to enable 30-day retention on a workspace, because it can use Enterprise Frontier Safeguards.